**`client.beta.sessions.threads.events.stream` (Python SDK, Claude Managed Agents)**

`client.beta.sessions.threads.events.stream` opens the event stream of one session thread, a single agent's thread in a Claude Managed Agents (beta) session. It takes the thread ID and `session_id`, and works as a context manager whose `stream` you iterate. The example prints the `text` blocks in each `agent.message` event's `content` and stops at `session.thread_status_idle`.

```python
with client.beta.sessions.threads.events.stream(
    thread.id,
    session_id=session.id,
) as stream:
    for event in stream:
        match event.type:
            case "agent.message":
                for block in event.content:
                    if block.type == "text":
                        print(block.text, end="")
            case "session.thread_status_idle":
                break
```